**Q: Read-only look at our org's connector request blocks from Go?**

Two beta methods on `client.Beta.Organization.ConnectorRequestBlocks` in the Anthropic Go SDK (anthropic-sdk-go) cover reading. `List` calls GET /v1/organizations/connector_request_blocks and returns `*pagination.PageCursor[anthropic.BetaConnectorRequestBlock]`. `Get` retrieves one block through GET /v1/organizations/connector_request_blocks/{directory_connector_id} and returns `*anthropic.BetaConnectorRequestBlock`.

```go
var listParams anthropic.BetaOrganizationConnectorRequestBlockListParams
page, err := client.Beta.Organization.ConnectorRequestBlocks.List(ctx, listParams)

var getParams anthropic.BetaOrganizationConnectorRequestBlockGetParams
block, err := client.Beta.Organization.ConnectorRequestBlocks.Get(ctx, directoryConnectorID, getParams)
```

Choose `List` when you want a page of blocks, and `Get` when you already have the `directoryConnectorID` string for the block you care about. Each method takes a `context.Context` first, uses its own params type, and returns an `error` alongside the result.